**Who can reach Claude through the iMessage channel**

In Claude Code, a channel is an MCP server that injects outside messages into the session you have open. Channels are in research preview, and the iMessage one runs on macOS. Since incoming texts become input to a working session, the plugin checks direct messages against a sender allowlist.

The account owner needs no enrollment. A message you send to yourself from Messages, on any device signed into your Apple ID, reaches Claude at once, because self-chat bypasses access control. Telegram and Discord, by contrast, build their allowlists with a pairing code. One macOS step remains: when Claude sends its first reply, an Automation prompt asks if your terminal can control Messages, and you click **OK**.

Everyone else is filtered out by default, so only your own messages pass through. A contact is admitted by handle at the Claude Code prompt:

```
/imessage:access allow +15551234567
```

A handle is either a phone number in `+country` format, as above, or an Apple ID email such as `user@example.com`.

Admission can carry more weight than chatting. When Claude meets a permission prompt and you are away from the terminal, the session pauses for an answer. Channel servers that declare the permission relay capability can forward those prompts for remote approval or denial, and for such a channel the same allowlist decides who may respond. Anyone who can reply through it can approve or deny tool use in your session, which is the authority to weigh before adding a sender.